While reviewing a junior colleague's project file for a Zoom Meeting SDK console program, a senior engineer notices that the list of symbols defined at compile time looks shorter than she expected. She wants something to compare it against.

The Visual Studio template in the Zoom plugin's Meeting SDK Windows reference supplies that list. The plugin is partner-built, made for Claude, and lives in Anthropic's knowledge-work-plugins repository. Under C/C++ → Preprocessor → Preprocessor Definitions the template has six entries:

```
WIN32
_DEBUG (for Debug config)
_CONSOLE
_UNICODE
UNICODE
%(PreprocessorDefinitions)
```

One entry carries a condition: `_DEBUG` is for the Debug configuration, and the words in parentheses are a note to the reader. The reviewer should also look for both spellings of the Unicode symbol, because the template lists `_UNICODE` and `UNICODE` separately, and for `%(PreprocessorDefinitions)` closing the list.